**Is my email address still linked to chats I share to improve Claude?**

Before anyone reviews a chat or coding session that a consumer user has allowed Anthropic to use for improving Claude, the connection between that data and the user's ID is removed. An email address is one example of such an ID. The user does not have to request this, because it happens automatically. Anthropic calls this de-linking, and it is one of the protections for Claude Free, Pro and Max accounts and for Claude Code used with them.